Right after a new hire sets up his workstation, the company's Windows video app refuses to sign in and returns a four-digit number starting with 1. He needs to know whether the problem is his credentials or something he can't fix himself.

Zoom Video SDK authentication errors are numbered from 1000, and the Zoom plugin's Windows troubleshooting guide in Anthropic's knowledge-work-plugins repository lists five. Code 1001, Auth_Error, calls for checking the JWT token. Code 1002, Auth_Empty_Key_or_Secret, means credentials have to be provided. Code 1003, Auth_Wrong_Key_or_Secret, means the credentials should be verified. Code 1004, Auth_DoesNot_Support_SDK, points to checking the SDK version. Code 1005, Auth_Disable_SDK, is the one he would escalate, since the guide's solution is to contact Zoom support.